Numbers that a design-space-explore variant manifest has already computed are taken as they stand from each variant's `properties` and `analysis_results`, with no re-derivation and no re-running of analyses that lie outside the skill's work. Whatever their origin, results get matched to a criterion and an option, each score carrying a citation to its document. These rules make up Step 2, "Ingest analysis results," of trade-study-report in the Claude for Manufacturing plugin.